**Q: When my tool finishes, I hand Claude the entire backend record. More data can't hurt, right?**

It can. Bloated tool responses use up context and make it harder for Claude to pull out what matters. When you design tools for the Claude API, have them return only high-signal information.

Two habits cover it. First, identify things with semantic, stable identifiers, slugs or UUIDs for example, in place of opaque internal references. Second, trim the output to the fields Claude needs in order to reason about its next step. In the Messages API this output is what you send back in a `tool_result` block, so filter the record before placing it there.